Claude Desktop 3.1623.4 is the earliest version that IT administrators should deploy when connecting the app to Claude for Government; any later version is also suitable. The devices that receive it have to meet Claude Desktop's system requirements, which set out device requirements for macOS and Windows. For a Windows fleet, administrators should also work through the Windows fleet checklist before the rollout.